**`parentSettingsBehavior` in Claude Code managed settings**

`parentSettingsBehavior` is a Claude Code managed settings key for Claude for Government devices that also run Claude Desktop. Where the managed settings govern Claude Desktop's sessions, the value `"merge"` layers the policy supplied by Claude Desktop underneath them, and that policy includes Code's sandbox. If the key is missing, Claude Code can ignore that policy.

```json
"parentSettingsBehavior": "merge"
```